Architecture Design is Phase 4 of the `/feature-dev` command in the Feature Development Plugin (anthropics/claude-plugins-official), and its goal is to design multiple implementation approaches with different trade-offs. Claude is told to launch 2-3 code-architect agents in parallel, each with a different focus chosen from these:

- minimal changes: smallest change, maximum reuse
- clean architecture: maintainability, elegant abstractions
- pragmatic balance: speed plus quality